# Which Request Form Retrieves a Telemetry Destination on Your Platform?

A telemetry destination is an OTLP/HTTP endpoint that receives OpenTelemetry spans from an organization's workspaces. Reading one is a GET request on three platforms: the Claude API, Claude Platform on AWS, and Google Cloud (Anthropic managed). Each URL ends in `/v1/organizations/telemetry_destinations/$DESTINATION_ID`. The host, the path prefix, and the authentication differ. All three commands below send `anthropic-version: 2026-10-21`, a string header that is optional for this endpoint.

**If you call the Claude API directly,** use `api.anthropic.com` and pass the API key as a bearer token.

```bash
curl https://api.anthropic.com/v1/organizations/telemetry_destinations/$DESTINATION_ID \
    -H 'anthropic-version: 2026-10-21' \
    -H "Authorization: Bearer $ANTHROPIC_API_KEY"
```

**If you use Claude Platform on AWS,** the host contains your region and the request is signed with SigV4. It also carries a session token header and a workspace ID header.

```bash
curl https://aws-external-anthropic.$AWS_REGION.api.aws/v1/organizations/telemetry_destinations/$DESTINATION_ID \
    -H 'anthropic-version: 2026-10-21' \
    --aws-sigv4 "aws:amz:$AWS_REGION:aws-external-anthropic" \
    --user "$AWS_ACCESS_KEY_ID:$AWS_SECRET_ACCESS_KEY" \
    -H "x-amz-security-token: $AWS_SESSION_TOKEN" \
    -H "anthropic-workspace-id: $ANTHROPIC_AWS_WORKSPACE_ID"
```

**If you use Google Cloud (Anthropic managed),** the host is `claude.googleapis.com`, and the project ID appears in a prefix before the endpoint path. The bearer token comes from gcloud application default credentials.

```bash
curl https://claude.googleapis.com/v1/projects/$ANTHROPIC_GOOGLE_CLOUD_PROJECT/locations/global/claudeOrganization/invoke/v1/organizations/telemetry_destinations/$DESTINATION_ID \
    -H 'anthropic-version: 2026-10-21' \
    -H "Authorization: Bearer $(gcloud auth application-default print-access-token)"
```

| Platform | Host | Authentication |
|---|---|---|
| Claude API | `api.anthropic.com` | Bearer API key |
| Claude Platform on AWS | `aws-external-anthropic.$AWS_REGION.api.aws` | SigV4 signing |
| Google Cloud (Anthropic managed) | `claude.googleapis.com` | Bearer gcloud access token |